Sam, a developer at a publishing house, asks Claude to save a note in `/srv/catalog/drafts` on a macOS server. Claude's edit is refused, even though he turned off approval prompts and his administrator says the drafts folder is listed as writable.

The explanation lies in the parent folder. His administrator set `mode` to `ro` on the `allowedWorkspaceFolders` entry for `/srv/catalog`. In an SSH remote session with Claude Desktop 2.31226.0 or later and a Linux or macOS host, that gives Claude Code on the host rules that deny edits. Where the rules apply, Claude's file tools refuse to create or change a file under the path, even in bypass permissions mode. A writable entry inside a read-only one is read-only for those tools too. For Claude's file tools to write drafts, the writable folder has to sit outside `/srv/catalog`.